**I ran up more Claude usage on Amazon Bedrock than I meant to last month. How do I request my money back?**

Usage of Claude through Amazon Bedrock is non-refundable. One group of customers has a further person to talk to: if you have a private offer and a direct contract with Anthropic for your Bedrock usage, you can reach out to your Anthropic relationship manager for additional assistance. Both conditions are part of that description, the private offer and the direct contract with Anthropic. Treat this as a channel for additional assistance and not as a promise of a refund. If that arrangement doesn't describe you, the general rule applies and your Claude usage on Amazon Bedrock can't be refunded.